Getting an answer from another Claude model after a refusal involves two decisions: picking a model that can take the request over, and adjusting the request for it. The `speed` field is one example of an adjustment. In your own retry, you delete `speed` to run at standard speed, and you keep it only where you have fast mode on the second model, with any beta that it needs. For the eligible models and the request changes that go with them, Claude Platform provides the reference page called Fallback models.